Copy.ai is a go-to-market (GTM) AI platform that helps go-to-market teams concentrate on strategy rather than routine, time-consuming tasks. According to Anthropic's case study of the company, millions of professionals use the platform to simplify their most critical GTM workflows. The software covers work from content creation and localization to outbound prospecting and deal coaching. Many of these capabilities are powered by Claude, Anthropic's family of AI models.